Listing the memory directory and reading a single memory file use the same command with different paths. Claude sends the first `input` below to see what is stored and the second to open one file:

```json
{"command": "view", "path": "/memories"}
```

```json
{"command": "view", "path": "/memories/customer_service_guidelines.xml"}
```

Either object arrives inside a `tool_use` block whose `name` is `memory`, which identifies it as a call to the Claude API's memory tool, supported on Claude 4 and later models.